The JSON validates and the URL looks fine, yet a job queue at a ticketing marketplace has sent the same call to Claude Platform's Compliance API twenty times and received 400 Bad Request each time. More attempts will not help. A 400 from the Compliance API means the request was syntactically valid but the server rejected a parameter or a header, or the Compliance API is not enabled for the organization. The developer should mark the job as failed, read `error.message`, fix the cause that it names (or enable the Compliance API if the message says it is not enabled), and then resend. Two values of `error.details.error_code` need other handling. With `transcript_page_read_limit_exceeded`, the same request must not be resent, and with `api_key_not_restricted_to_organization`, a new key is required.